A developer building an internal activity report for a company's Claude rollout wants to count how many documents and dashboards staff produce, and how many comments each document collects.

The Compliance API supplies part of that. It records Claude artifacts made in conversations and in the Artifacts tab at the artifact level. For docs, it records events for the doc itself, but activity inside a doc, such as edits and comments, isn't recorded yet. The comment count has to stay out of the report for now.

Dashboards built from the Data template are Claude Data artifacts. The Compliance API records when these are created, viewed, edited, or deleted, but doesn't include their content. The developer can report those events, though not the charts or figures inside each dashboard.